Before researching similar trials and FDA guidance for a clinical protocol, Claude needs to know what the intervention is and needs a tool for ClinicalTrials.gov. The Clinical Trial Protocol skill, published by Anthropic in the GitHub repository anthropics/healthcare, names one requirement for each need in its Step 1 research instructions: the ClinicalTrials.gov MCP Server under required tools, and `waypoints/intervention_metadata.json` under required files.